To simplify its codebase, a slide-design service considers creating accounts that open only with a Claude login and have no fallback. Plenty of its customers use Claude through their employers.

That design can lock people out. With Sign in with Claude, a beta feature, some people in Claude Enterprise organizations can't sign in with Claude. This holds even for people who signed up that way earlier, so a successful registration is no guarantee that the same path keeps working for that customer.

The fix belongs in the account design: give every account another way to log in. For the slide service, that includes accounts first created through Claude, so an affected customer can still reach saved presentations by the second method.